Aggregated performance data can be fetched in Claude Code by typing "query my MLflow metrics". Questions for the official MLflow documentation use a different prompt, "search MLflow docs for [topic]", where [topic] stands for whatever the user wants to look up. Both prompts appear in the Claude marketplace listing for the MLflow Skills plugin, which depends on MLflow 3.8+.